**Q: My teammate leaves `project` out of `AnthropicGoogleCloud` and it works. When I do it, my first request errors. Why?**

Your credentials probably differ. In this Anthropic Python SDK client, `project` (or `ANTHROPIC_GOOGLE_CLOUD_PROJECT`) is needed only when the client derives the base URL, and it can often be filled in for you. The client takes it from an explicit `credentials=` object that exposes one, such as a service-account credential's `project_id`. It can also be back-filled lazily on the first request from the project that Application Default Credentials (ADC) resolve to: a service-account keyfile, the `GOOGLE_CLOUD_PROJECT` environment variable, or instance metadata.

With plain user ADC, an explicit `token_provider`, or credentials without a project, nothing can be resolved, and the first request raises an error asking for `project`. Pass it explicitly or set `ANTHROPIC_GOOGLE_CLOUD_PROJECT`.